Zoom Realtime Media Streams (RTMS) for Zoom Webinars carries a warning in the zoom-rtms skill, which is the RTMS reference skill of the Zoom plugin for Claude. The skill's wording is: "Only **panelist** streams are confirmed available. Attendee streams may not be individual." In other words, the skill confirms availability for panelists alone and leaves separate per-attendee streams uncertain.